Vishal Virani, CEO and co-founder of the website generator Rocket, explained in Anthropic's case study why the company stayed with Claude when it needed better designs. His words were: "The code quality is up to the mark, very low hallucination—we didn't want to compromise on our solutioning depth by switching to another model." This was his assessment of the output Rocket's team had seen on a platform originally built on Claude Sonnet 4.